A one-time consent prompt started appearing for each user of third-party (3P) Claude Desktop deployments in v1.25927.0 (2026-08-04), triggered by bootstrap settings that run local commands. Credential helpers and local connectors are examples. An administrator can pre-approve them for all users with a key whose default is `false` and which must come from MDM or a local configuration file, since no other delivery route is accepted. It launched as `trustBootstrapLocalExec`. Its name became `trustBootstrapDelivery` in v1.26832.0 (2026-08-06), with existing profiles using the old name still working.